**`invalid_token` and `not_entitled` from a Claude Desktop bootstrap server**

Two error bodies separate a bad token from a missing entitlement. `401` with `{ error: "invalid_token" }` means the bearer token failed verification. `403` with `{ error: "not_entitled" }` means `payload.roles` contained neither `cowork-user` nor `cowork-power-user`. Both come from the reference Node.js handler for a Claude Desktop bootstrap server, the HTTPS endpoint that serves user configuration. That handler verifies Microsoft Entra tokens through `jose`, where `TENANT` is the Entra tenant and `CLIENT_ID` the registration's client ID:

```js
const JWKS = createRemoteJWKSet(
  new URL(`https://login.microsoftonline.com/${TENANT}/discovery/v2.0/keys`),
);
const { payload } = await jwtVerify(token, JWKS, {
  issuer: `https://login.microsoftonline.com/${TENANT}/v2.0`,
  audience: CLIENT_ID,
  algorithms: ["RS256"],
});
```